**Q: We hit the same Zoom GET URLs over and over. I assume a short in-memory cache is a reasonable way to save requests?**

Yes. Caching GET responses is the first best practice in the rate-limits reference of the Zoom plugin, found in Anthropic's knowledge-work-plugins repository. Its example, `cachedGet`, keeps a `Map` keyed by URL, and each entry holds the parsed data and a timestamp. `CACHE_TTL`, the time an entry stays valid, is 60000 ms (1 minute). A younger entry is returned directly; otherwise the function fetches again and stores the fresh result.

```javascript
const cache = new Map();
const CACHE_TTL = 60000;  // 1 minute

async function cachedGet(url, options) {
  const cached = cache.get(url);
  if (cached && Date.now() - cached.timestamp < CACHE_TTL) {
    return cached.data;
  }
  
  const response = await fetch(url, options);
  const data = await response.json();
  
  cache.set(url, { data, timestamp: Date.now() });
  return data;
}
```